Claude Tag's own account in a tool is what lets it do a channel's shared work there, and without one it can't. Claude Tag is Claude working in Slack channels on Team and Enterprise plans. The account is usually an email address that Claude Tag can be invited with. Some tools that do not support email accounts offer service accounts, which serve the same purpose. A member's own connector to the tool, meaning the tool on their personal claude.ai account, can still serve that member's requests once they allow it.